A CLAUDE.md rule that tells Claude not to do something should also name the replacement. CLAUDE.md is the guidance file Claude Code loads at launch, and a bare ban in it leaves the door open. Two wordings show the difference:

- Leaves it open: "Don't use default exports."
- Closes it: "Use named exports, not default exports."

Because the second wording says what to do instead, nothing is left for Claude to misinterpret.